Hostinger Connector, a plugin in the Claude marketplace, extends to Hostinger VPS (virtual private server) operations. With the plugin, Claude can control three aspects of a VPS: its firewalls, its snapshots and its monitoring. One example prompt from the plugin's listing asks Claude to "show VPS metrics for the last 24 hours".